**Q: Our Slack defaults turn Claude Tag off, yet one channel shared in our Enterprise Grid reads as enabled. Nobody set it on that channel or its workspace. Where is `true` coming from?**

Probably from another workspace in the Grid. In the Claude Tag API (beta, Claude Enterprise only), one Slack channel can be set up under more than one workspace of its Enterprise Grid. When neither the channel nor its own workspace sets `enabled`, a `true` stored for that channel under the other workspace wins over your organization's Slack defaults. This path exists for `enabled` alone. The channel's `model`, `instructions`, `environment_id`, `guest_policy` and `reply_mode` are never taken from the other Grid workspace.